**Our Compliance API was off for a week. Once it's back on, the Claude Tag changes from that week appear in the Activity Feed, right?**

They won't appear. The Activity Feed records a Claude Tag change only while the Compliance API is on for your organization. Changes made while it is off, or before it was first turned on, leave no events, so it has to be on at the moment a change happens.

While it is on, a single Activity Feed query finds changes from both places where Claude Tag can be edited: claude.ai and the Claude Tag API (in beta, for Claude Enterprise organizations only). Both record the same events, with a few exceptions such as replacing a secret.